In Claude Code's auto mode, a classifier that blocks a tool call is a different outcome from a classifier that yields no usable verdict, as happens after a failed request. OpenTelemetry data from v2.1.307 through v2.1.311 separates these in the `category` attribute of `claude_code.safety_event`. An actual block appears as `"auto_mode_block"`, explained by `classifier_category` when `OTEL_LOG_TOOL_DETAILS=1` is set. A missing or unusable verdict appears as `"auto_mode_no_verdict"`, explained by `reason_code`. The event was dropped in v2.1.312, so later versions report neither value.